To describe a new research idea on a single page, Anthropic's bio-research plugin has Claude fill in six entries: a short project name, the biological question at stake, the way it will be answered, the unique angle, the reason the work matters, and which ideation prompts ("intuition pumps") led to it. Their headings are Title, The Question, The Approach, What's Novel, Why It Matters and Intuition Pump(s) Used. Together they form Core Idea, the first page of the Intuition Pumps skill's Problem Ideation Document.